A product manager at a logistics startup has to report the same sprint's progress to her VP on Monday and to her engineers on Tuesday, and she is tired of rewriting it by hand. Anthropic's Product Management plugin, published in the GitHub repository anthropics/knowledge-work-plugins, includes a skill called stakeholder-update that generates an update tailored to the audience and the cadence. The plugin is designed primarily for Cowork, Anthropic's agentic desktop application, and it also works in Claude Code. It is installed with two commands:

```
claude plugin marketplace add anthropics/knowledge-work-plugins
claude plugin install product-management@knowledge-work-plugins
```

She invokes the skill with `/stakeholder-update` followed by the update type and audience, which is what its argument hint, `<update type and audience>`, asks for:

```
/stakeholder-update weekly executives
```